**Where does the Cookbook's starter RAG example store its vectors, and who makes the embeddings?**

*I'm trying to work out what infrastructure I need before I open the notebook. I figured Claude produces the embeddings.*

In this example the embeddings come from Voyage AI. The basic Retrieval Augmented Generation (RAG) system in the Claude Cookbook RAG guide, published July 2, 2024, has two retrieval ingredients: an in-memory vector database and Voyage AI embeddings. The notebook generates those embeddings with the `voyageai` Python library, while the `anthropic` library handles the calls to Claude. Plan on having a Voyage AI API key in addition to your Anthropic key.